A `fallbacks` field and the header `anthropic-beta: server-side-fallback-2026-07-01` on model calls mean that a self-hosted Claude Managed Agents server is requesting server-side fallback. It makes that request by default, and only with the `anthropic` provider. Should a proxy at `ANTHROPIC_BASE_URL` refuse the field or the header with status `400` or `422`, the server repeats the call with both left off. The switch behind this behavior is `inference.model_fallback` (`CMA_INFERENCE__MODEL_FALLBACK`), which defaults to `true`.